**Q: A teammate says a model our organization isn't allowed to use should come back as 403 Forbidden. We're seeing 404. Is the Claude API misreporting?**

No, 404 is the normal response there. The Claude API returns 404 `not_found_error` in three cases: the endpoint is unknown, the model is not found, or the model is not available to your organization. A nonexistent model and one your organization cannot use produce the same response, with a message that starts with `model: <id>`.

A 404 is not retryable, so look for the cause instead of resending. Confirm the endpoint path, then check the model ID for typos such as `claude-sonnet-4.6` in place of `claude-sonnet-4-6`. Calling `GET /v1/models` shows which models your organization can use.